`max_tokens` of 64,000 is the recommended output cap for agentic Claude API work, and it is also the published starting point at `xhigh` or `max` effort.

```json
"max_tokens": 64000
```

The number is a default with an override. Before setting it, read the target model's section of the Effort parameter documentation, because a `max_tokens` value recommended there replaces 64,000. Responses this large should be streamed.